**`srcdoc`, an unflagged `sandbox`, and `<img>`**

`srcdoc` is the `<iframe>` attribute that carries model-written HTML on a custom eval or hillclimb page in the `claude-api` skill's tooling. The HTML is escaped like any other attribute value, and the frame's `sandbox` attribute lists no `allow-` flags. That frame is the only permitted place for such HTML. Model-written SVG has a separate rule and appears solely as an `<img>`.

```html
<iframe sandbox srcdoc="&lt;h1&gt;Model output&lt;/h1&gt;"></iframe>
```